# Design note: why an LLM gateway for Claude Desktop should leave errors alone

Sessions in Claude Desktop's Claude and Code tabs stay inside the model's context window by compacting: one request asks the model for a summary of the conversation, and the session proceeds from it. A gateway between the app and the provider supports this only if it streams responses, passes back the provider's `usage` object, and forwards errors unchanged. The third requirement matters in two situations, since the session decides what to do next from the error it receives.

**Too-long errors.** Suppose the session assumes a bigger window than the gateway or provider allows. Requests over the actual limit fail. When the provider's too-long error reaches the session intact, it compacts and tries again. When the gateway has altered the error, that recovery doesn't happen. Where the mismatch is known in advance, as with a natively 1M model that the provider serves with just 200K tokens, an administrator can set the auto-compact window so that sessions compact earlier.

**Rejections of the 1M beta value.** A gateway may refuse `context-1m-2025-08-07` in the `anthropic-beta` header. The wording of its `400` determines the result:

| Message in the `400` | Session behavior |
| - | - |
| Contains `context-1m-2025-08-07` | Sends the request again without the value and assumes a 200K-token window |
| Only the gateway's own text, such as `upstream rejected the request` | Leaves the value in place, and the user's first message fails |

A gateway that substitutes generic text for the rejection message therefore turns a fallback to 200K tokens into a failed first message.